**Q: My TypeScript prototype started from the "Reference: Custom Tool Loop" sample. So far it has only a read-only lookup, but I'm adding a tool that creates tickets. What changes with async tools?**

The sample, in both its Python and TypeScript forms, works with Claude Managed Agents async tools. What it lacks is any record of the calls it has started or the results they produced. That's acceptable while every tool is safe to repeat, like your lookup.

Ticket creation isn't safe to repeat, and several idle events can list the same call, even one already under way. Before adding that tool, extend the loop: store each call's event ID before starting it and its result before sending it, in storage that outlives your client.